**The curl command for `user.custom_tool_result`**

`user.custom_tool_result` hands a custom tool's output to a Claude Managed Agents session (beta). A custom tool is one the client executes, so this request goes out only after the agent's call is allowed and the client has run the tool. `$SESSION_ID` holds the session's ID.

```bash
HEADERS=(
  -H "Content-Type: application/json"
  -H "x-api-key: $ANTHROPIC_API_KEY"
  -H "anthropic-version: 2026-10-21"
  -H "anthropic-beta: managed-agents-2026-04-01"
)

curl -X POST https://api.anthropic.com/v1/sessions/$SESSION_ID/events \
  "${HEADERS[@]}" \
  -d '{"events": [{"type": "user.custom_tool_result", "custom_tool_use_id": "sevt_abc123", "content": [{"type": "text", "text": "No linting errors found."}]}]}'
```